Extended thinking, which is deprecated, remains the only route to interleaved thinking for two supported models. Interleaved thinking is reasoning between tool calls. Claude Opus 4.5 (`claude-opus-4-5-20251101`) and Claude Haiku 4.5 (`claude-haiku-4-5-20251001`) need extended thinking combined with the beta, whose header is `interleaved-thinking-2025-05-14`. The exception applies on every platform that offers the feature, the Claude API included.